# 401 errors continue although Claude Code has a stored login

Repeated 401 failures in Claude Code v2.1.225 or later, despite a stored login, can mean that a token set in the environment is still being sent, because Claude Code doesn't fall back from it to the login's token. Check `/status` for an `Auth token` row. To keep using a long-lived token, create a new one with `claude setup-token` and restart Claude Code with it. To use the login, unset the variable first and then run `/login`. The variable, which that row names, is `CLAUDE_CODE_OAUTH_TOKEN`.